**Finding the exact scopes before writing Zoom Docs code**

Before implementing a call to a Zoom Docs endpoint, a developer should open that operation's page on the Zoom API Hub and read the exact scopes, the named permissions, listed there. The check is needed for each operation because Zoom defines scopes operation by operation and often uses granular scope names. This advice appears in `zoom-docs.md`, the Zoom Docs API reference of the Zoom plugin in Anthropic's knowledge-work-plugins repository.